The automated release PR pipeline of the anthropic-sdk-typescript repository is the usual route by which the Anthropic SDK for TypeScript reaches npm. CONTRIBUTING.md says that changes made via this pipeline should publish to npm automatically. If changes aren't made through the automated pipeline, the guide says "you may want to make releases manually."